The copy-editing prompt of Anthropic's Clinical Trial Forecast skill (`copyedit_section.md`) fixes the labels of grounding bullets in a stage-by-stage narrative. There are exactly four, each used once per stage and in this order: **Anchored on**, **Model choice**, **Why not**, **Swing**. If the input has several bullets with the same label, such as three "Data:" bullets, Claude merges them into one and moves per-source detail into the stage's table if there is one. It relabels *Data* as Anchored on, *Modeling choice* as Model choice, *Alternatives considered* as Why not, and *What it does to the forecast* as Swing.